An astronomy club's website streams long observing guides from Claude to the browser. Once in a while a guide begins, goes quiet for several minutes, and then fails. The volunteer developer wants guides to tolerate silence without making the site's ordinary, non-streaming questions wait any differently.

The Anthropic Python SDK, by default, fails a stream that has already started once 5 minutes pass with no data. The targeted fix is to pass `timeout` to `with_options()` on the streaming request itself, where `None` means no limit:

```python
from anthropic import Anthropic

client = Anthropic()

stream = client.with_options(timeout=None).messages.create(
    max_tokens=1024,
    messages=[{"role": "user", "content": "Write an observing guide for Saturn."}],
    model="claude-opus-5-6",
    stream=True,
)
```

Putting `timeout` on the client is the wrong tool for this goal, because a client-level value also changes the limit for non-streaming requests, which default to 10 minutes.